**When can I finally delete messages I kept for a running async tool?**

*I held on to my early history because an async call was running when compaction hit. Is it stuck in my requests forever?*

No. Wait for a later `compaction` block from threshold compaction (the Claude API's beta `compact_20260112` edit) that meets two conditions: it holds a summary, and no async call was running at it. A call is running if its latest `tool_result` before the block has `status: "running"`. Once such a block arrives, every message ahead of it can be removed. The call merely ending is not enough. Note one side effect: if the removed messages include a `tool_addition` or `tool_removal` block, dropping them reverses that change.